An engineer building a data warehouse for a retail chain needs a table that records which staff signed up for which Claude courses, and wonders whether one person can appear twice for the same course.

The Admin API returns this as Claude Academy enrollment objects. A member has at most one enrollment in each course, so a member and course pair maps to one row. Times are in UTC. An enrollment looks like this:

```json
{
  "type": "academy_enrollment",
  "id": "acen_01JABCDEFGHXYZ",
  "actor": {
    "type": "user_actor",
    "user_id": "user_01J3K4L5M6N7P8",
    "email_address": "sam@example.com"
  },
  "course_id": "acco_tk9do23ky8ac",
  "course_title": "Claude Code 101",
  "status": {
    "type": "in_progress"
  },
  "created_at": "2026-10-03T16:20:00Z",
  "updated_at": "2026-10-04T09:12:30.500000Z",
  "badge_issued_at": null
}
```

The table needs columns for `type`, `id`, `actor`, `course_id`, `course_title`, `status`, `created_at`, `updated_at` and `badge_issued_at`, with the nested `actor` and `status` objects flattened or stored whole.